Before letting an AI assistant touch client books, a senior reviewer at an accounting practice has two questions. Can she decide which changes wait for her sign-off, and can she later see what was done? The Intuit Accountant Suite connector, which lets accounting and bookkeeping firms work on QuickBooks client books from Claude, answers both. The user chooses which actions Claude can take on its own and which need approval. She might, for example, let Claude categorize transactions independently while requiring her approval for adjusting journal entries. Completed work is then recorded in a full audit log, a record she can consult to see what was carried out. The connector's marketplace listing introduces this arrangement with the sentence "You stay in control."